The words `github.com` in a rejected repository URL's error don't mean that a self-hosted Claude Managed Agents server works only with GitHub. The server returns that `400` message for any URL on a host that isn't listed, whichever hosts the operator has allowed. The place to look is `git.allowed_hostnames`. An entry there permits port 443, or else the single port written in it, such as 8443 in `git.example.com:8443`.